When the native Insights feature in Threads shows a source breakdown, a question that can be taken up is where users discovered a piece of Threads content. Explaining this, under that condition, is the purpose of a skill that Automations.app includes in its Claude marketplace plugin Threads Insights - Automations.app. The skill is named `threads-discovery-sources`.